Glean Client REST API requests, as described in the API reference of the enterprise-search skill (anthropics/claude-tag-plugins), all share one form. Each is a `POST` carrying a JSON body, addressed to `${GLEAN_BASE_URL}/rest/api/v1/...`, and each sends the same two headers:

```
Authorization: Bearer ${GLEAN_API_TOKEN}
Content-Type: application/json
```

This holds for the search, getdocuments and feedback endpoints alike, including the calls that only read data.